A developer on a newsroom's technology desk is keeping an inventory of everything the team adds to Claude, and he records the tool names that each addition exposes. He expects a service covering seven jurisdictions to have a long list. Twinkle Hub, the government and parliamentary open data service in the Claude marketplace, lists three tools:

```
discover_tools
execute_tool
inspect_tool
```

His inventory entry for Twinkle Hub therefore has three lines, for `discover_tools`, `execute_tool` and `inspect_tool`. These are the tools listed for a service whose data spans the United States, the United Kingdom, Taiwan, Hong Kong, South Korea, Japan and Singapore, all offered through one queryable interface.